**Missing `admin:*` permission when managing TRES Finance settings**

When a user does not hold the `admin:*` permission, the fix is for the org admin to grant access, so the admin is the person to contact. In the TRES MCP GraphQL API, the symptom of that missing permission is a 403 or "Permission denied" error. Both the meaning and the remedy are given by tres-settings-management, the skill for organization and platform settings in the TRES Finance plugin for Claude Code.